Starting two calls together and holding a third until they finish is a legitimate way to process three tool requests from one Claude API response. So is running all three at once, or all three in their listed order. The API leaves execution order for parallel tool use to the developer, who can use `Promise.all` or `asyncio.gather` for the concurrent part. This freedom stops at batched calls from the browser use tool and the computer use tool, which have to be executed one after another.